**Every new Access Transparency event fails its inclusion proof at once**

When all new events stop matching the signed root hash of the transparency log (beta) together, an outdated verifier may be unable to rebuild their leaf version, meaning the set of fields each log entry commits to. Preserve the output and a copy of the state file, then rerun with the latest release against the original `--state` file. Treat it as a security finding if you were up to date already or upgrading does not clear it. The signal is exit status `1` from `axt-verify`, whose newest release installs with Go 1.27 or newer:

```bash
go install github.com/anthropics/axt-verify/cmd/axt-verify@latest
```